Three columns and two rows hold the tier differences in a differentiated science lesson: Below (Group A), At (Group B) and Above (Group C) across the top, with "Students do" (fragments, at most 25 words a cell) and "Worksheet tasks" (at most 40 words a cell) down the side. It must be one `table` block rather than a labeled paragraph stack for each of the three tiers. What the groups have in common, the phenomenon and the materials, goes above it in one sentence marked "ALL STUDENTS". Anthropic's `k12-lesson-differentiation` skill sets this layout for each tiered activity phase of its teacher plan.